The Verification Portal (https://portal.anthropic.com) is where a company confirms which of its organizations don't process protected health information (PHI), as part of planning for Enterprise Frontier Safeguards (EFS, in beta) on Claude Platform. Anthropic keeps a record of the confirmation, called the no-PHI record. Creating an organization in the portal, or linking one there, usually includes that confirmation.